Headless runs of Claude Code gained a way to recover from a flagged `rm` in release 2.1.277. Two pieces of information make that possible: the specific `rm` command that was flagged is named, and a guard is suggested, written as follows.

```
${VAR:?}
```

Both additions appear in Claude Code's dangerous-rm permission prompt.